From 80% to 98%: that is how far Claude adoption rose at one regulated healthcare company, measured from the start of its company-wide rollout. Taking Claude Enterprise across the whole organization required less than a quarter. Both results come from Anthropic's customer Q&A with League, a 12-year-old maker of software for health plans and providers.